**Preparing a package mirror for an offline Claude Desktop install**

Tasks, sandboxed Code sessions, SSH remote sessions and saved sign-ins each depend on system packages that an Ubuntu device pulls from its existing mirror through `apt`. Tasks use the QEMU and UEFI firmware packages, the sandbox uses `bubblewrap` and `socat`, and SSH remote sessions use `openssh-client`. Saved sign-ins and keys rely on `gnome-keyring`, except on a device with KDE Plasma. Check the mirror for all of them, because the offline `.deb` of Claude Desktop on third-party (3P) carries only the app, the Claude CLI binary and the VM workspace bundle.